`client.messages.create(...)` is the method for prompt caching requests in both the Python and TypeScript SDKs for the Claude API. It needs no beta prefix. The beta-prefixed forms found in older examples are outdated and should be replaced.

Python:

```python
# Outdated
client.beta.prompt_caching.messages.create(**params)

# Correct
client.messages.create(**params)
```

TypeScript:

```typescript
// Outdated
client.beta.promptCaching.messages.create(/* ... */);

// Correct
client.messages.create(/* ... */);
```